A sourcing engineer notices something that looks inconsistent. Her supplier emails are marked held, but the bid package above them still says it is sendable even though items are missing from it.

This is intended in the `supplier-quote-request` skill of Claude for Manufacturing. The HELD label, which marks a draft that something is stopping, applies to supplier emails only. The request-for-quote (RFQ) package always keeps this header:

```
=== SUPPLIER RFQ PACKAGE — SENDABLE ===
```

Two reasons are given. The buyer releases the package at its own gate, separately from the emails, and the package's missing items are listed outside it. The engineer should therefore look outside the package block for what it lacks, and not read its SENDABLE header as a sign that nothing is missing. The email drafts carry their own HELD or SENDABLE status.